An operations team lets Claude call tools against its ticketing system. The developer already screens prompts and now wants to stop a risky action just before it runs. She expects to design a second response format.

Inference hooks, available only to Claude Enterprise organizations, need no second format. When Anthropic sends her AI security server a tool call frame, a request about tool calls instead of a prompt, the server answers with the same HTTP 200 JSON verdict under the same rules:

```json
{
  "action": "deny",
  "deny_reason": "Bulk ticket deletion is not allowed."
}
```

`allow` lets the tool calls run and the response continue. `deny` stops all of the tool calls and ends the response with the same error as a denied prompt, including the `deny_reason`. Text delivered before the first tool call is not taken back, so the user may already have seen part of the response.